**Am I right that when the QuanterLab plugin follows a strategy, it's placing real trades?**

No. The QuanterLab plugin's listing in the Claude marketplace describes following a strategy as a simulated paper trade, meaning that the trade is a simulation. That feature is listed alongside two related ones. The plugin can scan an index for candidates, and it can run the strategies that you have saved. You can then follow one strategy as the simulated paper trade. The index scan, the saved-strategy runs and the paper trade all go through your QuanterLab account.